**Moving a session-creation request between Anthropic, AWS and Google Cloud**

A developer who already starts Claude Managed Agents sessions against `https://api.anthropic.com` and wants the same call on AWS or Google Cloud can keep the JSON payload and three headers (`Content-Type: application/json`, `anthropic-version: 2026-10-21`, `anthropic-beta: managed-agents-2026-04-01`) unchanged. The address and the credentials need rewriting: the Anthropic call sends an API key as a bearer token, Claude Platform on AWS signs with SigV4, and Google Cloud (Anthropic managed) sends a Google Cloud access token. On every route the operation being called is the beta Create Session endpoint, POST `/v1/sessions`.